**Q: Before I design around it: where does Claude's server-side refusal fallback *not* work?**

The beta `fallbacks` parameter, which has the API retry a refused request (on `claude-fable-5-2`, for instance) with another model inside the same call, has three kinds of gaps:

- **Batches API:** the parameter is rejected.
- **Amazon Bedrock, Vertex AI and Microsoft Foundry:** the parameter is unavailable.
- **Claude Platform on AWS:** the docs don't list it, so don't plan on it being there.

On Bedrock, Vertex AI, Foundry and Claude Platform on AWS, register the client-side `BetaRefusalFallbackMiddleware` on your Python SDK client instead. For batch jobs, leave `fallbacks` out of the request. Fallbacks are opt-in, so a refused request with none configured simply stops.